**LetsFG: all airports and split tickets**

LetsFG, the flight and hotel booking plugin for Claude, widens a flight search in two ways, in a step its marketplace listing describes as opening the map. It considers every airport in both cities, the one the traveller leaves from and the one they arrive in. It also considers split tickets, meaning two one-way fares, when those two fares beat a return fare.